A regional sales manager reviews open deals with her reps every Monday. For each one she asks the same things: what the buyer requires, which rivals are involved, and whether any advice has come in lately. She wondered which of those questions Claude could help with once Klue was connected.

The Klue connector, listed in the Claude marketplace, includes five deal tools, all carrying the `deals_` prefix:

- `deals_find-opportunities`
- `deals_get-buyer-requirements`
- `deals_get-competitors`
- `deals_get-recent-deal-tips`
- `deals_get-deal-tip`

Their names follow her Monday questions closely: finding opportunities, getting buyer requirements, getting competitors, and getting deal tips, either the recent ones or a single tip. Klue's listing describes deal support as part of what the connector provides, including cited answers for sellers on what to do next in deals that are in flight.